**Chunking and embedding: steps 1 and 2 of RAG**

Chunking and embedding generation open the retrieval-augmented generation (RAG) pipeline in Claude Academy's "Building with the Claude API" course. Chunking breaks the original document into manageable pieces of text. Embedding generation then passes each piece through an embedding model, which converts it into a numerical embedding, meaning a list of numbers. In the course example, a report becomes two chunks, one on medical research and one on software engineering, and an imaginary two-number model embeds them as [0.97, 0.34] and [0.30, 0.97].